Blank lines have begun appearing in the status panel of a patent-search assistant. The panel prints the notes that Claude writes between one search and the next, and the gaps started when the developer moved the assistant to Claude Sonnet 5.6.

On the Claude API, those notes between tool calls are progress updates, and they arrive as `thinking` blocks. Claude Sonnet 5.6 hides the longer ones by default: an update longer than a sentence or two comes back as an empty `thinking` block. The panel prints a blank line for each of these.

To fill the panel, the developer sets the thinking `display` value to show the updates. Anyone migrating to Claude Sonnet 5.6 should plan for this change along with a second one: thinking is always on for that model, and starting at `low` effort limits the cost and latency it can add.